How much fetched text enters the context on each web fetch call can be capped for a Managed Agents agent on Amazon Bedrock. The cap is measured in tokens and covers text only, so it does not apply to PDFs or other binary content. The Anthropic Terraform provider calls this setting `max_content_tokens`, a Number in the `web_fetch` config of `anthropic_beta_bedrock_agent`. Here an arbitrary value of 2000 is used.

```terraform
tools = [{
  agent_toolset_20260401 = {
    configs = [{
      web_fetch = {
        enabled            = true
        max_content_tokens = 2000
      }
    }]
  }
}]
```